An operations lead at a logistics firm wants dispatchers to receive an automatic summary from Claude each morning. Some colleagues pay for Claude individually, the office is on a Team plan, and the parent company is on Enterprise, so he needs to know who can set this up.

The feature is scheduled tasks in Claude Cowork, which run described work on a recurring schedule. They are available on all paid plans: Pro, Max, Ultra, Team, and Enterprise.

Two extra conditions apply to the legacy interface, recognizable by a message box that shows **Chat** and **Cowork**. In that interface, scheduled tasks on web and mobile are in beta on Team plans. On Enterprise plans, an owner needs to enable Cowork on web and mobile first. If a parent-company colleague with that message box can't schedule anything from a phone, the lead should ask an Enterprise owner to enable Cowork there.